**Worked example: a progress display on Claude Sonnet 5.6**

Suppose a developer runs a chat app that makes streaming Messages API calls to Claude Sonnet 5.6. Streaming means that output arrives in pieces. The app's screen has two areas. One shows thinking summaries, which are summaries of Claude's thinking, and the app relies on that area to show users that a request is progressing. The other shows Claude's response text.

Anthropic's changelog entry of Dec 21, 2026 describes how each kind of output behaves on Claude Sonnet 5.6, and the same description holds for Claude Opus 5.6.

The thinking area no longer fills in gradually. Thinking summaries are not streamed on these two models. Each summary is delivered whole when its thinking block, the part of the output that holds the thinking, finishes. While a block is still in progress, its summary has not yet arrived, so the summary cannot serve as a running sign of progress.

The response area keeps its incremental behavior, because response text still streams on Claude Opus 5.6 and Claude Sonnet 5.6.

To keep a progress indicator, the developer can follow Anthropic's suggestion for apps that stream thinking to show progress, which is to display a streamed token count in its place. Anthropic marked that count as beta in the Dec 21, 2026 entry. With this arrangement the token count signals progress, each summary appears all at once when its thinking block ends, and the response text streams in.